`chat:write`, described as "Manage Chat Message Info", is a Zoom classic OAuth scope. The Zoom plugin in Anthropic's knowledge-work-plugins repository lists it as covering the creation and deletion of shared spaces and updates to their settings. It also covers adding and removing members, promoting members to administrators, demoting administrators, transferring ownership and moving shared space channels. Beyond shared spaces, its APIs include Add a custom emoji, Delete a custom emoji, Delete a chat file, and Perform operations on the message of channel.